Anthropic Human Review is the step in which people at Anthropic look at what Anthropic's automated safety monitoring finds in an organization's prompts and responses. The reviewers are a small, specialized team of approved staff, and no other team reviews those findings. New workspaces that use Anthropic-managed storage start with Anthropic Human Review turned on. The team's access depends on the setting: it can reach a workspace's data only while Anthropic Human Review is on.